The help desk at a manufacturing plant receives a wave of tickets after a network change: Claude requests fail with a 400 status and the text "Multiple anthropic-allowed-org-ids headers." The technician on duty checks the list of approved organization IDs, finds the plant's ID there, and can't see what is wrong.

The message is a header configuration error from Tenant Restrictions, the feature through which Enterprise plans and Console organizations restrict a network to approved Claude accounts using a proxy-injected header. It appears when a header name shows up more than once on the same request, so the contents of the list aren't the issue. The fix is in the proxy: configure it to overwrite each header instead of appending a duplicate. An organization missing from the allowlist would produce a 403 error, not this 400.